Row one of a Claude API cost shortlist is not necessarily diff number one. Imagine that a model change has the highest potential saving and prompt caching ranks second. Caching still gets the earlier number, since `/claude-api cost-optimize` numbers its diffs with quality-neutral free wins first, then effort and budgets, then model. The table signals the difference to readers through a fixed caption: "ranked by savings ceiling, not application order."